**Will a plugin audit script leave entries in the Activity Feed?**

Mostly not. A script that calls the read endpoints of the Plugins API (Admin API) for a Claude Enterprise organization can list plugins, retrieve versions and view shares without the Compliance API's Activity Feed noting it. One read is the exception. When the script downloads a plugin's files and the plugin comes from a member's personal marketplace, the feed can record the download under the name `claude_plugin_archive_accessed`.